**`hasHeader()` and `withHeader()` inside a PHP workspace middleware**

`hasHeader()` and `withHeader()` are the two `RequestInterface` methods that a workspace middleware for the Claude API PHP SDK uses. The first checks whether `anthropic-workspace-id` is already on the request, and the second adds it when it is absent. The closure then hands the request to `$next` and returns a `ResponseInterface`. Use it with an API key that isn't scoped to one workspace.

```php
use Anthropic\Client;
use Psr\Http\Message\RequestInterface;
use Psr\Http\Message\ResponseInterface;

$workspaceMiddleware = function (RequestInterface $request, callable $next): ResponseInterface {
    if (!$request->hasHeader('anthropic-workspace-id')) {
        $request = $request->withHeader('anthropic-workspace-id', 'wrkspc_...');
    }

    return $next($request);
};

$client = new Client(requestOptions: ['middleware' => [$workspaceMiddleware]]);
```